**A reset in one case, a rejection in the other**

Two different things can happen to fast mode when a Claude Managed Agents (beta) agent changes models. If the update doesn't mention it, the agent goes back to standard speed. If the update asks for it and the new model lacks support, the request fails with a 400 error and nothing on the agent changes, as with any unsupported setting. To stay in fast mode on a model that supports it, put `speed: "fast"` in the `model` object; otherwise the value is `"standard"`.